**File attachments in Claude for M365**

Claude for M365, the Claude add-in for Excel, PowerPoint, Word, and Outlook, sends its working material to a *model endpoint*, which is whichever service the deployment is configured to request model responses from. Conversation text, attachments, and the document content that Claude is asked to work with all go there. In a third-party platform deployment, the endpoint belongs to the organization: its own Vertex AI, Bedrock, Azure, or gateway endpoint.

Attached files have a further path when the user is signed in with a Claude account. The add-in uploads each file to Anthropic, using the user's Claude sign-in, at the moment of attachment. The upload therefore happens before the message is sent. A file expires 28 days after the add-in uploads it, unless Anthropic does not accept an expiry for the user's organization, in which case the file is uploaded with none. The add-in never deletes these files itself.

The expiry has a start date. The add-in began setting it on September 15, 2026, and earlier versions uploaded files without any expiry.

One organization setting removes the upload. When the organization's Claude settings turn off "Code execution and file creation", the add-in uploads no files and Claude runs no code on Anthropic's servers. The same happens when the add-in cannot read those settings. File content still leaves the device in this mode: the add-in reads the files locally, then sends what Claude reads from them, along with attached images, to the model endpoint.